**Three rules for writing with AI (AI Fluency for Scientists, beta)**

AI Fluency for Scientists (beta) on Claude Academy gives three rules for writing with AI:

- **You are accountable.** Your name is on the message, so every claim in it is yours to defend.
- **Read everything before you send it.** This includes anything Claude drafted, shortened or rephrased.
- **Work in pieces and in rounds.** Start with the structure, move to each piece, then to the whole, and give feedback every time.